**How do I start a continuously polling self-hosted worker for Claude Managed Agents in Python, and which credential does it use?**

Use `EnvironmentWorker` from `anthropic.lib.environments`. The worker authenticates with your environment key, which goes to `AsyncAnthropic` as `auth_token` and to the worker as `environment_key`. Set `ANTHROPIC_ENVIRONMENT_KEY` and `ANTHROPIC_ENVIRONMENT_ID`, and create a writable `/workspace` beforehand. The feature is in beta.

```python
import asyncio
import os
from anthropic import AsyncAnthropic
from anthropic.lib.environments import EnvironmentWorker


async def main() -> None:
    environment_key = os.environ["ANTHROPIC_ENVIRONMENT_KEY"]
    environment_id = os.environ["ANTHROPIC_ENVIRONMENT_ID"]
    async with AsyncAnthropic(auth_token=environment_key) as client:
        worker = EnvironmentWorker(
            client,
            environment_id=environment_id,
            environment_key=environment_key,
            workdir="/workspace",
        )
        task = asyncio.create_task(worker.run())
        await task


asyncio.run(main())
```

Keeping `worker.run()` in a task lets you cancel it at shutdown, typically from `SIGINT` and `SIGTERM` handlers.